**Q: My find-and-replace changed the main model to `claude-fable-5-2`, and now every request with the advisor tool returns a 400. The advisor is Claude Opus 5.5, which was fine yesterday. Why?**

The advisor has its own `model` value, and it needs updating too. With the advisor tool, which is in beta, the main model is called the executor, and each executor accepts only certain advisors. A Claude Fable 5 executor accepts Claude Opus 5.5 and Claude Fable 5, among others. A Claude Fable 5.2 executor accepts neither of them and returns a 400 error.

Set the advisor's `model` to `claude-fable-5-2` or `claude-mythos-5-2`, the only two accepted values. Claude Mythos 5.2 is limited to organizations verified through Anthropic's verification programs.